`allowManagedModsOnly` is an option of the policy plugin. Version 0.3.328 of the Claude Agent SDK for TypeScript added support for it in `managedSettings` that the host application supplies. The host's value does not have the last word: where an administrator has managed settings, the administrator's settings still win over it.